**`amount` versus `list_amount`**

`amount` is what usage cost after discounts and before any credits are applied. `list_amount` prices usage at list rates. The two sit together in each row from the cost endpoint of Claude Platform's beta Usage and Cost Analytics API, next to a `currency` field that is always `"USD"`. Each is a decimal string denominated in cents with six decimal places, which makes `"41280.000000"` equal to $412.80.